**`program_error` or `completed` after a thread fails**

`program_error` and `{"type": "completed"}` are both possible results when a thread of a workflow run fails or can't be created in Claude Managed Agents (beta). The workflow, the agent-written program being executed, decides which. If it lets the failure end the run, the result is `error` with `program_error`. Otherwise the run can end `completed`, which means only that the workflow finished running. To locate failed work, read the events of each of the run's threads.